# How to load the Zoom Virtual Agent web SDK with the Campaign-First Pattern

The partner-built Zoom plugin in the GitHub repository anthropics/knowledge-work-plugins is a Claude plugin for planning, building and debugging Zoom integrations. Its Virtual Agent web example, "Campaign and Entry Patterns", marks the Campaign-First Pattern as the recommended approach for web integrations and treats entry ID as a fallback. The campaign-first setup has three steps.

**Step 1: Load the SDK.** Add a script tag whose `src` points to `zcc-sdk.js`. The API key travels on that same tag, in a `data-apikey` attribute. `YOUR_API_KEY` is a placeholder that you replace with your own key.

**Step 2: Wait for the ready event, then call `show()`.** Register a listener on `window` for the event named `zoomCampaignSdk:ready`. The first call inside the handler is `window.zoomCampaignSdk.show()`.

**Step 3: Subscribe to `engagement_started`.** Still inside the ready handler, and after `show()`, pass the event name and a callback to `window.zoomCampaignSdk.on`. The callback in the plugin's example only writes `engagement started` to the console.

The complete markup looks like this:

```html
<script data-apikey="YOUR_API_KEY" src="https://us01ccistatic.zoom.us/us01cci/web-sdk/zcc-sdk.js"></script>
<script>
window.addEventListener('zoomCampaignSdk:ready', () => {
  window.zoomCampaignSdk.show();
  window.zoomCampaignSdk.on('engagement_started', () => {
    console.log('engagement started');
  });
});
</script>
```

Two different listening mechanisms appear in this code. The ready event is caught with the browser's `window.addEventListener`, while `engagement_started` is caught with the SDK object's own `on` method. Both calls on `window.zoomCampaignSdk` sit inside the ready handler, and neither one runs at the top level of the script.